**Can tool runner compaction be triggered by code instead of a token count?**

Yes. With the Claude TypeScript and Ruby SDKs on API version `2026-10-21`, there are two ways to get a tool runner conversation compacted. One is automatic: a `compact_20260112` edit with an `input_tokens` trigger. The other leaves the timing to you, for example when your agent has just finished one phase of its work. For that, call a method on the runner object: `runner.compactBeforeNextTurn()` in TypeScript, or `compact_before_next_turn` in Ruby.